**Tracing two requests through Claude's automatic prompt caching (Python SDK)**

A copy-editing tool sends a long house style guide with every call to Claude Opus 5.6 through the Messages API. The only caching-related line is the top-level `cache_control` argument:

```python
import anthropic

client = anthropic.Anthropic()
style_guide = open("house_style.txt").read()

response = client.messages.create(
    model="claude-opus-5-6",
    max_tokens=1024,
    cache_control={"type": "ephemeral"},
    system=style_guide,
    messages=[
        {"role": "user", "content": "Edit this paragraph to match the style guide: ..."}
    ],
)
print(response.usage.model_dump_json())
```

Placing `cache_control` at the top level selects automatic caching. The cache breakpoint, the point in the prompt up to which content is cached, is put on the last cacheable block without the developer naming one.

**First call.** The system looks for a cached copy of the prefix, meaning the prompt from its beginning up to the breakpoint, left by a recent query. Nothing matches yet, so the entire prompt is processed, and the prefix is written to the cache once the response starts.

**What the prefix contains.** It is assembled in a fixed order: `tools` first, `system` second, `messages` last, ending with the block that carries the breakpoint. Here there are no tools, so it holds the style guide and the user's message.

**Second call.** The editor asks for a tighter version, and the tool resends the same system prompt and history with the new turns appended. The lookup finds the earlier prefix and reuses it, which lowers processing time and cost. The breakpoint then advances to the new last cacheable block, so the longer history is cached as well. This forward movement is why automatic caching suits multi-turn conversations best.

Printing `response.usage` after each call shows that request's usage.